Before every write, a ski resort's nightly sync job fetches the current state of Claude in each Slack channel, purely so that it never sends the same change twice. The developer wonders whether all that defensive checking is needed.

For nearly every write it can go. In the Claude Tag API, which is in beta and limited to Claude Enterprise organizations, a repeated change leaves the resource exactly as the first request left it. Attaching a Bundle shows the pattern. The first attach produces a Bundle target, the `btgt_` record that names a channel or workspace. Sending the same attach again returns `200` with that existing target.

One exception remains: creating a Bundle. Repeating that request makes a second Bundle, so the job keeps its check there and lists Bundles before resending after a timeout or a `5xx` error.